Someone who wants an animated background in Claude Desktop can find a collection of them in the Claude marketplace. The collection is an open gallery, which means users can browse existing backgrounds and also contribute their own. BasaltLabs makes it, and the plugin that provides this gallery is named Backdrop.